Reviewers approved a pull request that added cache markers to a log-triage agent, and everyone assumed the savings were in place. A later refactor of how prompts are assembled went out without anyone checking again.

Prompt caching on the Claude API should be verified from usage data, since code review cannot show whether requests actually hit the cache. On a warmed-up loop, two signs indicate health. `cache_read_input_tokens`, the input served from the cache, should dominate regular `input_tokens`. And `cache_creation_input_tokens`, the input newly written to the cache, should be roughly one turn's worth. If it is closer to the size of the whole conversation, the history is being rewritten and a cache-breaker is the thing to look for. The check needs repeating after every prompt-assembly change, so the team should read these fields again now that the refactor has shipped.